**Q: When measuring how much extra an acquirer paid, I compare the offer with the share price from just before the deal was announced. Have I got that right?**

Yes. That measure is the control premium, and the baseline is called the unaffected price. The valuation reference of the initiating-coverage skill, in the equity-research plugin of Anthropic's anthropics/financial-services repository, defines the unaffected price as the target's stock price 1-2 days before the announcement. The formula is:

```
Control Premium = (Offer Price - Unaffected Price) / Unaffected Price
```

The calculation belongs to precedent transactions analysis, and the reference gives 20-40% as the typical range.